`account:read:settings` and `account:update:settings` are the stems of the Zoom account settings scopes in granular-scopes.md, the granular OAuth scopes reference of the partner-built Zoom plugin in Anthropic's knowledge-work-plugins repository. According to the reference, "Get account settings" uses `account:read:settings:admin` or `account:read:settings:master`, and "Update account settings" uses `account:update:settings:admin` or `account:update:settings:master`. Neither stem is listed without a suffix.